To have free session slots waiting before sessions arrive in a Claude Code self-hosted environment (public beta for Team and Enterprise plans), let the orchestrator start standby runners ahead of demand. It doesn't pre-warm by default, because the controlling flag, `--min-idle`, starts at `0`. Setting it to N makes the orchestrator hold no fewer than N slots idle. Extra standby runners should clean up after themselves, which you arrange on the runner side by setting `--exit-if-unused-min`.

```bash
claude self-hosted-runner orchestrator --hooks-dir ./hooks --min-idle 4
```